**Q: The planning prompt in the Claude Cookbook orchestrator-workers recipe lists "formal" and "conversational". Will I always get those two versions?**

No, they serve as format examples rather than fixed subtasks. The Python `ORCHESTRATOR_PROMPT` asks the orchestrator, the LLM that plans the work, for 2-3 distinct approaches and illustrates the XML shape with entries like this:

```xml
<task>
<type>formal</type>
<description>Write a precise, technical version that emphasizes specifications</description>
</task>
```

In the sample run of the recipe, whose default model is `claude-sonnet-5-5`, the task was a product description for an eco-friendly water bottle. The orchestrator chose three approaches of its own: `technical-specifications`, `lifestyle-emotional` and `benefit-practical`. Deciding subtasks at runtime from the specific input is what separates this pattern from pre-defined parallel workflows.